Fewer interruptions for the user, more autonomy for the agent, and a complete brief at the start describe a coding product that performs well while using tokens efficiently. In practice, the product requires fewer human interactions, offers an autonomous feature such as an auto mode, and has the task, intent, and relevant constraints stated in the first human turn. For Claude Opus 4.8, the matching model setting is the effort parameter, which tunes intelligence versus token spend, at `xhigh` or `high`.